# Life of a Zoom Virtual Camera, Callback by Callback

In the Zoom Meeting SDK for Windows, the raw-data send interfaces (IZoomSDKVideoSource for video, IZoomSDKVirtualAudioMicEvent for audio, IZoomSDKShareSource for screen share) share one pattern: the application implements the interface, passes it during meeting join or start, and the SDK calls back when it is ready to send. This timeline follows the virtual camera in the Zoom plugin's send-raw-data example from anthropics/knowledge-work-plugins.

**Initialization.** The SDK calls `onInitialize(IZoomSDKVideoSender* sender, IList<VideoSourceCapability>* support_cap_list, VideoSourceCapability& suggest_cap)`. The class saves `sender` in its `video_sender_` member, since frames are sent through it later.

**Property changes.** Through onPropertyChange the SDK suggests a resolution and frame rate based on the network. The example prints the three values:

```cpp
void onPropertyChange(IList<VideoSourceCapability>* support_cap_list,
                      VideoSourceCapability suggest_cap) override {
    std::cout << "Suggested: " << suggest_cap.width << "x" 
              << suggest_cap.height << " @ " << suggest_cap.frame << "fps" << std::endl;
}
```

**Sending begins.** A call to onStartSend signals that the SDK is ready. The class starts its `PlayVideo` loop on a separate thread and detaches it:

```cpp
void onStartSend() override {
    std::thread([this]() { PlayVideo(); }).detach();
}
```

**Sending ends.** In onStopSend the class sets `running_ = false`. The loop condition is `while (running_ && video_sender_)`, so the thread leaves the loop at its next check.

**Teardown.** The onUninitialized callback sets `video_sender_` back to nullptr. A null sender ends the loop as well, even if the flag is still true.

The plugin's virtual microphone example starts and stops by the same method, using onMicStartSend for the detached thread and onMicStopSend for the flag.